**Claude API, organization MCP tunnels: how do I look up one specific certificate, and how do I archive it?**

Two endpoints in the organization MCP Tunnels group address an individual certificate, and both are deprecated. Each path needs two identifiers, the tunnel's `{tunnel_id}` and the certificate's `{certificate_id}`.

Get Tunnel Certificate uses GET:

```
GET /v1/organizations/tunnels/{tunnel_id}/certificates/{certificate_id}
```

Archive Tunnel Certificate uses POST, on the same path with `/archive` added at the end:

```
POST /v1/organizations/tunnels/{tunnel_id}/certificates/{certificate_id}/archive
```

Take care not to confuse the second one with Archive Tunnel, which is `POST /v1/organizations/tunnels/{tunnel_id}/archive`, has no certificate segment, and is also marked Deprecated.